`drop_block`, a mode of `prefix_mismatch_behavior` on the Claude API, is one way to keep a sliding-window history: the window stays, and the retained turns' thinking, which fails the preserved-thinking prefix check once older turns are gone, is given up. A deterministic, recorded strip of those `thinking` blocks is equivalent in effect. The other choices replace the window. One is server-side compaction or context editing. The other is simple compaction, which sends a summary plus the new turn and replays nothing older.